The issuer of a server certificate that you create for an MCP tunnel in Claude Enterprise must be a certificate authority (CA) that is active on the tunnel, and it must sign the certificate directly. Active means that the CA has been added to the tunnel and is neither revoked nor expired. The server certificate must also be within its own validity period.